**On-call handoff: alerts for turns that cannot be resumed**

Our services use Resumable Messages, a beta enabled by the header `resumption-2026-10-08`, in which a stopped response can return a resumption token for continuing the turn. Three alerts involve cloud-specific behavior. Identify the platform before anything else.

**Alert: long request ended with no token, duration near 30 minutes.**
Check whether the traffic goes to Claude Models on Google Cloud (Anthropic managed). That platform can end a request once half an hour has elapsed, and no token comes back when it does. The default server timeout of 60 minutes is too late to pause the turn. Confirm that the request sends the beta header, and set the top-level `server_timeout_minutes` to an integer from 15 to 29. Duration is a clue and not proof, since other conditions can also prevent a token. For instance, a compaction request never gets one.

**Alert: paused turns queued for a batch job.**
On Claude Models on Google Cloud (Google managed), remove them from the queue. A Google Cloud batch prediction job is unable to resume a turn, as its requests cannot send a token. Resend them as regular requests within the 24-hour token lifetime.

**Alert: similar failure on the Amazon Bedrock deployment.**
Expect limits that mirror the Google managed offering. Requests in a Bedrock batch inference job get no token and cannot submit one, and message threads are unavailable on both platforms. The difference is ownership: a Bedrock token belongs to the AWS account, whereas a token from the Google managed offering belongs to the Google Cloud project. Verify that the retry worker runs under the account or project that received the token.